**Q: I see `claude_directory_domain_added` in our compliance feed. Does that mean somebody added an email domain to our organization?**

No. In the Compliance API feed (`GET /v1/compliance/activities`), `claude_directory_domain_added` records that an organization added a domain name it intends to prove it controls, and these domain names are separate from the organization's email domains. The name is in the `domain` field:

```json
{
  "type": "claude_directory_domain_added",
  "domain": "example.com"
}
```

This abridged record shows only that the name was added. A check of whether the organization controls the name is recorded as a different activity, `claude_directory_domain_checked`.